`best` in the `_state.json` of an eval hill-climbing loop marks the leading round so far in improving a Claude-powered app against a fixed eval. It is picked against `goal`, which names the metric or perf field being optimized, the direction, and the metrics to hold. The report's headline metric does not automatically decide it. In this example the loop pushes `pass` higher while holding `cost_usd`:

```json
{ "goal": {"target": "pass", "direction": "higher", "hold": ["cost_usd"]},
  "best": {"round": 1, "test_score": 0.70},
  "train_ids": ["case_01"], "test_ids": ["case_02"] }
```